# Zoom Video SDK for Web: Media-Related Events Sorted by Payload Shape

The video, audio, screen share and media events of the Zoom Video SDK for Web reuse a few payload shapes. Sorting the fifteen events by shape shows how each handler must be written.

**No payload.** `auto-play-audio-failed` fires when auto-play is blocked, and `device-change` fires when a device is added or removed. Neither passes any data.

**Start or stop, with a user.** Two events carry `{action: 'Start'|'Stop', userId}`. They are `peer-video-state-change`, for a peer's video going on or off, and `peer-share-state-change`, for a change in a peer's share.

**Dimensions.** `video-dimension-change` and `share-content-dimension-change` both carry `{width, height, type}`, the first for video and the second for share size.

**A `state` field.** Four events have one:

| Event | Payload |
|---|---|
| `video-active-change` | `{state: VideoActiveState, userId}` |
| `video-capturing-change` | `{state: VideoCapturingState}` |
| `active-share-change` | `{state: 'Active'\|'Inactive', userId}` |
| `device-permission-change` | `{name, state}` |

**A named type.** `active-speaker` delivers an array, `ActiveSpeaker[]`. `passively-stop-share` delivers a `PassiveStopShareReason` when a share is stopped passively.

**Shapes used once.** The audio event `current-audio-change` carries `{action, source?, type?}`, with two optional fields. `host-ask-unmute-audio`, raised when the host asks for unmute, carries `{reason}`. The media event `network-quality-change` carries `{level, type, userId}`.